**Special ranges that `gatewayInternalNetworks` refuses**

`gatewayInternalNetworks`, the Claude Code managed setting (v2.1.268 or later) that permits a Claude apps gateway on owned public IPv4 space, refuses blocks overlapping space that is never an organization's network:

- `198.18.0.0/15` and `192.0.0.0/24`, which VPN and NAT64 clients hold as local addresses
- the documentation ranges `192.0.2.0/24`, `198.51.100.0/24`, and `203.0.113.0/24`
- the reserved ranges `0.0.0.0/8` and `192.88.99.0/24`
- multicast `224.0.0.0/4`

Blocks inside `240.0.0.0/4` are allowed.